**Q: What goes into the upside and downside discussion in a report built with the initiating-coverage skill, and how long is each part?**

That is the Scenario Analysis. Task 5 (Report Assembly) of the skill, in Anthropic's financial-services repository, marks it as critical new writing of 1,500-2,000 words, in four parts:

- The Bull Case takes 500-700 words on specific parameters, catalysts, probability and valuation.
- The Base Case takes 300-500 words on the most likely scenario and its rationale.
- The Bear Case takes 500-700 words on downside triggers, parameters, probability and valuation.
- The Scenario Comparison takes 200-300 words.

Claude also inserts `task4_charts/chart_14_scenario_comparison.png` and builds a Word table from the financial model's Scenarios tab, with Bull/Base/Bear as columns and key metrics as rows.